An office administrator at an immigration law firm has seen new software bought and then ignored, and she asks who will help her colleagues once the contract is signed. For Eve Legal, an AI-native platform for plaintiff-side law firms built on Claude, the answer is a group called the AI outcomes team. According to Anthropic's case study on Eve, this dedicated team guides every new firm through its first 90 days. In doing so it automates 80% of the work that the firm previously did manually. The case study presents the team as the reason that results on the platform are not left to chance. The 90 days and the 80% are the case study's figures for how Eve brings new firms on.